**`JoinParam4WithoutLogin`**

`JoinParam4WithoutLogin` holds the join details for a participant who enters a meeting without logging in, using the Zoom Meeting SDK for Windows. In the join example of the zoom-meeting-sdk-windows skill (partner-built Zoom plugin, anthropics/knowledge-work-plugins), it is reached as a reference to `joinParam.param.withoutloginuserJoin` after `userType` is set to `SDK_UT_WITHOUT_LOGIN`. Five fields are filled: `meetingNumber`, which arrives as a `UINT64`; `userName`, a wide string; `psw`, taken from the password's `c_str()`; and the flags `isVideoOff` and `isAudioOff`.

```cpp
JoinParam joinParam;
joinParam.userType = SDK_UT_WITHOUT_LOGIN;

JoinParam4WithoutLogin& params = joinParam.param.withoutloginuserJoin;
params.meetingNumber = meetingNumber;
params.userName = L"Bot User";
params.psw = password.c_str();
params.isVideoOff = false;
params.isAudioOff = false;
```